After linking Microsoft 365 in the connector settings on claude.ai, an operations specialist opens Claude Code and expects the service to be there. It doesn't show up, although the web app lists it as connected.

Connectors set up on claude.ai carry over to Claude Code automatically on one condition: Claude Code's active authentication method must be a claude.ai subscription login. Claude Code's own error for Anthropic-hosted MCP (Model Context Protocol) servers says the same thing, noting that connecting through Settings → Connectors on claude.ai requires `claude auth login`. She checks that Claude Code is signed in with a claude.ai subscription and that it is the same account she used on claude.ai/customize/connectors. If she earlier added her own entry for `microsoft365.mcp.claude.com`, she also runs `claude mcp remove <name>`, because a manual entry at the same URL can hide the connector.